Which comes first when reconnecting to a Claude Managed Agents session without losing events, the history or the live stream? The answer is split in two. Opening the stream happens before the history is read, and consuming the stream happens after. The wait between those moments is safe because an open stream is buffering on the server side while the client iterates over `events.list()`. In the TypeScript SDK, the opening step is `await client.beta.sessions.events.stream(session.id)`, and the `for await` loop over the returned stream runs last.